**Writing a three-paragraph instruction to a live agent**

*Hi! I've got a fairly long correction to give my Claude Managed Agents session and I'd love to keep the paragraphs separate. How does the input line in the ant terminal view handle that?*

Use Alt+Enter or Ctrl+J wherever you want a line break, and save plain Enter for the end. In the terminal view of `ant beta:sessions connect` (`ant` CLI 1.32.0 or later), Enter submits what you typed as a `user.message` event, so pressing it after the first paragraph would send only that much.

Check the session's state before you compose anything long. When a session is `terminated` or has been deleted, the view is read-only and you can't message the agent from it.